Tool use provides external system integration for Claude: it connects Claude to databases, APIs, and other services. External systems are otherwise inaccessible to Claude, which by default knows only its training data. The connection runs through the application, with Claude requesting the data it needs and the developer's server running code to fetch it from the external system.